`data.deployment_run_id` is the field that links the Claude Managed Agents webhooks for one scheduled deployment run. A run's `deployment_run.started` event and its `deployment_run.succeeded` or `deployment_run.failed` event carry the same value. Payloads are thin, so the details come from fetching the deployment run: `session_id` after a success, `error.type` and `error.message` after a failure. In this Python SDK example, `record` is your own function.

```python
event = client.beta.webhooks.unwrap(raw_body, headers=headers)
data = event.data
match data.type:
    case "deployment_run.started" | "deployment_run.succeeded" | "deployment_run.failed":
        record(data.deployment_run_id, data.type)
```